**Q: We want our own Claude Cowork plugin, but mapping everything our team does feels like a huge project. Do we need the whole design up front?**

Most teams don't begin that way; they start small. The usual path is to create one skill, meaning a single playbook, for the most repetitive task, and then add another. By the time the collection has three or four skills and the connectors that matter, it's a plugin worth sharing with the team. Cowork can do the packaging with you, bundling the skills and the connectors they depend on. Before building anything, check the Directory under Customize → Plugins in case your admin has already published plugins for your organization.